**Design note: an image-tagging pipeline on the Claude Message Batches API (Go)**

*Goal.* Tag a large photo catalog through the Claude Message Batches API, which handles Messages API requests asynchronously, using the Anthropic Go SDK.

*Feature check.* The requests rely on vision. Batches support most Messages API features, with vision, tools and caching among them, so the image requests can be batched.

*Splitting.* The splitter tracks both request count and total size. It closes a batch before it would pass 100,000 requests or 256 MB, whichever limit comes first.

*Submission.* Each chunk becomes a slice `requests` of type `[]anthropic.MessageBatchNewParamsRequest`, where every entry has a `CustomID` naming its photo. The pipeline saves `batch.ID` for later steps.

```go
batch, err := client.Messages.Batches.New(ctx, anthropic.MessageBatchNewParams{
    Requests: requests,
})
if err != nil {
    log.Fatal(err)
}
fmt.Println(batch.ID, batch.ProcessingStatus)
```

*Monitoring.* A worker repeats the following check once every 60 seconds and reports the count of unfinished requests until the batch has ended.

```go
batch, err = client.Messages.Batches.Get(ctx, batch.ID, anthropic.MessageBatchGetParams{})
if err != nil {
    log.Fatal(err)
}
if batch.ProcessingStatus != anthropic.MessageBatchProcessingStatusEnded {
    fmt.Println("processing:", batch.RequestCounts.Processing)
}
```

*Collection deadline.* Results can be fetched for 29 days after the batch is created. The pipeline records the submission date and copies results into the catalog as soon as processing ends.

*Failures.* For an `anthropic.MessageBatchErroredResult` named `r`, the pipeline logs `r.Error.Error.Type` and `r.Error.Error.Message`. Entries of type `"invalid_request_error"` go to a repair queue, because such a request must be fixed before it is resubmitted.